**Q: With self-hosted Claude Managed Agents, how does my authorization server work out which agent is asking and what it may get? Some requests don't include a scope at all.**

Identify the agent by two claims of its workload authorization grant (the JWT that the deployment signs): `iss` and `agent_id`. Together they must name an agent that the deployment's operator listed for you. Avoid `sub`, which can change, and avoid any claim that agents share.

Then decide what the agent may have. Confirm that it can use the MCP server named in the `resource` parameter, and that it can have what the `scope` parameter requests. When `scope` is absent, apply your server's default and confirm that the agent can have that.